**The gear in voice mode on Claude Mobile**

The gear shown during voice mode in the Claude mobile app opens the choices for Claude's voice and speed. Voice mode is the feature for spoken conversations with Claude, and the user taps the gear while in it. The gear sits in the top right corner. On iPhone there is an exception: in some chats it appears at the bottom left instead.